A new PostgreSQL database is open to every role, live session text included. So on a Kubernetes deployment of self-hosted Claude Managed Agents, creating the restore target is followed at once by reapplying whatever `CONNECT` restrictions and default privileges the current database has. The target is created from the `postgres` database with `CREATE DATABASE <database>_restored OWNER <role>;`, using the database and role names in your connection string. This step, like renaming and deleting databases, takes a database administrator login.